**Q: How do I find out whether someone turned off Cowork entirely for our organization?**

Query the Claude API's compliance activities feed, `GET /v1/compliance/activities`, for the type `org_cowork_disabled`. Its object name is `OrgCoworkDisabled`, and it records that Cowork was disabled for the organization. Changes to individual Cowork features, such as the "Auto" permission mode or the in-app browser, are logged under separate types like `org_cowork_auto_mode_disabled` and `org_cowork_browser_pane_disabled`. Filter with the `activity_types[]` query parameter, and keep paging until `has_more` is `false`, because a page can hold fewer than `limit` activities while more remain:

```
GET /v1/compliance/activities?activity_types[]=org_cowork_disabled
```